Remote Control, the Claude Code feature for continuing a local session from claude.ai/code or the Claude mobile app, keeps your full local environment available while you work from another device. That covers your filesystem, your MCP servers, your tools and your project configuration. There is also path completion on the web: at claude.ai/code, typing `@` autocompletes file paths taken from the project on your machine.